**Q: I came across "Loomi Connect" in the Claude marketplace. What is it?**

Loomi Connect is a plugin that lets Claude work with your Bloomreach Marketing and Search accounts. Its Claude marketplace listing describes it as "Bloomreach's layer for exposing commerce intelligence, marketing, analytics, and search."

After you sign in with Bloomreach SSO (single sign-on), Claude can read Marketing, analytics and Search data and use write tools on both products, limited to what your Bloomreach user is already allowed to do. On the Marketing side, campaigns and scenarios are written as drafts. Search merchandising writes change the live search configuration immediately for site visitors. You need a Bloomreach account with Loomi Connect enabled.